**What a demonstration recorder needs to collect**

To show Claude a task rather than describe it in words, a developer records a user doing the task and replays that recording as context. The recorder should take a screenshot every time an action occurs, and it should log clicks, keyboard input and changes in navigation. Voice narration is optional and lies outside this baseline. Anthropic set out those four items as the minimum for computer and browser use demonstrations in its May 13, 2026 article "Best practices for computer and browser use with Claude".